**A slow test suite behind an async custom tool**

Suppose the `run_tests` custom tool of a Claude Managed Agents agent wraps a synchronous function, `run_suite`, that holds its caller until the tests finish. Calling it directly from the `@beta_async_tool` function breaks a rule of the Python session tool runner pattern: async tools must not block, and the same holds for the developer's `approve()` decision function. The blocking call goes through `asyncio.to_thread` instead.

```python
import asyncio

from anthropic import beta_async_tool

@beta_async_tool
async def run_tests(test_path: str) -> str:
    return await asyncio.to_thread(run_suite, test_path)
```